# Thinking behavior on Claude Haiku 5.5

Anthropic launched Claude Haiku 5.5 (`claude-haiku-5-5`) on October 7, 2026, as its most capable model tuned for high-volume and latency-sensitive work. It arrived with a 1M token context window, 128k max output tokens, and adaptive thinking with the effort parameter. Its handling of thinking differs from what code written for Claude Haiku 4.5 may expect.

**The default.** Adaptive thinking is on by default in Claude Haiku 5.5, so a response can open with `thinking` blocks. A parser that treats the first block as the answer needs to allow for them. The text of those blocks is omitted unless the request sets `thinking.display` to `"summarized"`.

**Requests that can fail.** Manual extended thinking, configured with `budget_tokens`, can return a 400 error on Claude Haiku 5.5. The same is true of `temperature`, `top_p`, `top_k`, and assistant message prefill. Multi-turn code has one more hazard: sending thinking blocks back after changing `system`, `tools`, or earlier turns can also return a 400 error.

**Token counts.** The Claude Haiku 5.5 tokenizer produces more tokens for the same text, so counts measured on Claude Haiku 4.5 do not carry over.

**Skipping up-front thinking.** The setting `thinking: {type: "between_tools"}` turns off up-front thinking, and support for it is reported per model. On October 15, 2026, the Models API added `capabilities.thinking.types.between_tools` for that purpose. Both endpoints report it:

```
GET /v1/models
GET /v1/models/{model_id}
```

An application that wants `between_tools` on `claude-haiku-5-5`, or on any other model, can read that capability before it sends the setting.